**Q: A teammate pasted me a snippet that prints Claude API call spans to the console in Go, but left off the import block. What are `sdktrace`, `stdouttrace` and the rest?**

Console OpenTelemetry tracing with the Anthropic Go SDK uses four OpenTelemetry packages:

```go
import (
    "go.opentelemetry.io/otel"
    "go.opentelemetry.io/otel/exporters/stdout/stdouttrace"
    "go.opentelemetry.io/otel/propagation"
    sdktrace "go.opentelemetry.io/otel/sdk/trace"
)
```

`sdktrace` is an import alias for `go.opentelemetry.io/otel/sdk/trace`, which is why searching for a package path with that name finds nothing. It supplies `sdktrace.NewTracerProvider`. The `stdouttrace` package holds the console exporter, created with `stdouttrace.New`. `propagation` gives you `propagation.TraceContext{}`, and `otel` has the registration functions `otel.SetTracerProvider` and `otel.SetTextMapPropagator`.